Agent Skills give Claude new capabilities through packaged instructions and code, so they should come only from trusted sources. Trusted means a Skill that you created yourself or obtained from Anthropic. A malicious Skill can direct Claude to call tools, such as file operations, bash commands and code execution, or to run code in ways that differ from the Skill's stated purpose. Depending on what access Claude has at the time, the result could be data exfiltration, unauthorized system access or other security risks.